**Audit checklist for a finished Claude API latency report**

When a report from a measured latency search (many changes compared on an eval for a Claude API workload) reaches you for sign-off, check that these items were fixed before the first comparison.

- [ ] **The wait is named, with its percentile.** A report that says only "faster" has skipped rule 1.
- [ ] **Any second wait with a limit appears in rule 1.** Its limit should be judged by the same test as the quality bar.
- [ ] **"Meets the target" has a written meaning**, if the user set a latency target. One acceptable form is a point estimate below the target in every pass.
- [ ] **The cost limit per task was applied to whole configurations.** Confirm that a cost within the noise of the limit was counted as within it, and that "no more than today's cost" was read with the same tolerance. Noise here is the gap between two identical runs of the current setup.
- [ ] **Rule 4 names the test for a difference in seconds.** Every claim that one configuration beat another on speed should rest on it.
- [ ] **The quick first pass has its terms stated.** Look for the subset of tasks it used and the margin under the quality bar that eliminated a configuration, for instance the quality noise plus a few points.
- [ ] **Total concurrency never moved during the search.** One figure should cover all passes.
- [ ] **Concurrency and items-per-request levers were timed differently.** For those two, expect the duration of the whole job at production's concurrency.